FutureHouse was expanding beyond literature analysis at the time of Anthropic's case study. Skarlinski said: "Our next frontier is taking experimental data as it's generated and analyzing it as part of the agentic loop." The vision included automating code generation, data visualization and hypothesis refinement, and it requires advanced multimodal capabilities for understanding scientific graphs and processing experimental data. FutureHouse also planned to make its platform publicly accessible, with usage limits for individual researchers.